A Claude data export leaves out the record of the time you have Claude open. That record is separate from the monthly recap, the usage summary on Free, Pro, Max, and Ultra plans, whose saved copies are exported. Claude continues to record your open time when the recap is turned off, and the record stays when you select "Delete stored reflections" on the Reflect page, yet it never forms part of the export.